**`server_unrecognized_result`: an unreadable review**

Analysts at Wen's fintech startup report that Claude won't carry out certain actions that it used to. Wen recently added a step to the gateway that reshapes responses.

Her Claude Desktop diagnostic report shows a `no_verdict` line with reason `server_unrecognized_result`. The session can't read the `safeguard_results` field, which carries the provider's Auto mode verdicts, and actions that need a review don't run. If Claude Code's built-in safety check hasn't ended yet (it ends February 16, 2027, at 18:00 UTC), Wen turns off **Server-side Auto mode checks** for now by setting `inferenceGatewayAutoModeServerChecks` to `false`. Then she compares what the gateway returned to the client with the pass-through requirements. The field must arrive unchanged in the `delta` object of the `message_delta` streaming event, or at the top level of a non-streaming response.